Parsing issues and ambiguity are the reasons that spaces and commas are kept out of Model Context Protocol (MCP) tool names. The restriction also covers other special characters, meaning those beyond the permitted ASCII letters, digits, underscore, dash, dot and forward slash. It is written as a SHOULD NOT rule in SEP-986, the tool name format proposal (created 2025-07-16, Final status). Later protocol changes are absent from that document and are found in the current specification and its changelog.